**An agent approved earlier asks for something different**

An agent that got a token for one MCP server may next ask for another server or a wider scope. In a self-hosted Claude Managed Agents deployment, users create agents and pick those values along with the tenant, `aud_tenant`. An earlier approval therefore settles nothing about the new request. The authorization server repeats the complete set of checks, `resource` and scope included, for each signed JWT it receives, that is, for each workload authorization grant.